**Q: I came across something called AgentPhone in the Claude marketplace. What is it?**

AgentPhone is a connector listed in the Claude marketplace under the tagline "Phone numbers for AI Agents." It gives AI agents their own phone line. A connector like this one supplies tools that an agent, or you working in Claude, can call. With AgentPhone's tools, an agent can buy a dedicated US or Canada number, exchange messages from it and place voice calls. The listing describes the product as built for two-way conversation, meaning that the agent can read an incoming text thread or handle a live call and respond in context.